Getting a multiagent code review of a project takes two steps: change into the project's top-level folder, then pass the review request as an argument. The folder matters because the agents operate wherever the script was started, running model-written shell commands in parallel and without a sandbox. Only do this in a location and environment whose exposure you accept. The script is Claude's orchestration mode example in Python:

```bash
python orchestration_mode.py "Review this repository for flaky tests and propose fixes."
```